**Getting the full tree, and cleaning up, after `$.ui.mount`**

*`find` gives me one element at a time. When testing my Claude Code mod, can I get everything the pane drew? And how do I get rid of the drawing when I'm finished with it?*

The handle returned by `$.ui.mount` covers both needs. `drawn()` returns the entire element tree as it was last drawn, in contrast to `find`, which stops at the first match. `unmount()` removes the drawing.

```typescript
// PANE holds what Claude Code passes to ui.render for this pane
const ui = await $.ui.mount({ ...PANE, surface: 'terminal' })
await ui.press({ key: 'tab-two' })
const tree = await ui.drawn()  // whole tree, as last drawn
await ui.unmount()
```

A test that loops over several apps can call `unmount()` at the end of each pass, before mounting for the next `surface`.